Hours into labelling birdsong recordings, a conservation group's agent runs out of allowance. An ornithologist is about to answer a pending species question, and the developer wants the half-finished work to survive.

The order matters in a Claude Managed Agents session with async tools. At the session's `budget`, the server ends a script that makes another call after its first budget error. It also ends scripts that it had paused because the agent has a lot of unread output.

To keep those scripts, raise or remove the budget before any open call on their thread gets a result. For a call that waits on you, such as the species question, that means before you answer it. Change the budget first, and let the ornithologist reply second.

One further case: if only MCP Tasks run on a thread, the server cancels them and ends their scripts.